A purchasing assistant spends her mornings clicking through supplier websites and copying page text into a chat with Claude. She asks whether Claude could work on the pages directly. Claude in Chrome does that: it is the browser extension that lets Claude browse and act on web pages on the user's behalf.

Her employer is on a Claude Enterprise plan and her member role is set to "Custom," so access depends on the Claude in Chrome capability in her custom roles. An Owner, a Primary Owner, or someone whose custom role has Identity & Access set to "Can manage" opens Organization settings > Roles, edits a role assigned to her group, and toggles Claude in Chrome on. A custom role can't grant a feature that is disabled at the organization level.